Two identical rows, with the same start time and the same token figures, turn up in the trace store of a weather-briefing service for sailors. Its developer suspects the app called the Claude API twice and starts hunting for a bug in the send logic.

The app may be fine. Claude OpenTelemetry spans, each recording one step of a trace, can arrive more than once, for example when a delivery is retried. A repeat delivery shows up as rows sharing the same trace ID and span ID.

If the observability platform doesn't remove duplicates, the developer should count each span once by its trace ID and span ID. Applying that rule before summing `gen_ai.usage.input_tokens` and `gen_ai.usage.output_tokens` keeps a redelivered span from inflating the token total.